Sixty-four characters is the most that a run name or phase name will show when a Claude Managed Agents (beta) session reports a new dynamic workflow run, the execution of a plan that the agent wrote. Anything beyond that length is cut off. Code that stores these names, or compares them with names from elsewhere, should expect the shortened form. Each name is accompanied by a description, for the run and for its individual phases alike. The event that delivers all of this is `workflow_run.created`.